**Starting and stopping event listening in a Zoom Video SDK web app**

To react when something happens in a session, such as a participant joining, an app on the Zoom Video SDK for Web attaches a callback to the event's name, and the callback is handed a `payload`. When the app no longer wants that event, it passes the same event name along with the handler function to detach it. According to the Zoom plugin's event-handling guide in Anthropic's knowledge-work-plugins repository, the attaching call is `client.on` and the detaching call is `client.off`.

```javascript
client.on('event-name', (payload) => {
  // Handle event
});

client.off('event-name', handlerFunction);
```